**Q: How is IDC using Claude? Is it in a product of theirs, or something their own staff use?**

Both were reported. An article dated Oct 28, 2026 on Anthropic's Claude enterprise announcements page, titled "IDC brings Quanta into Claude and adopts Claude across the company", described two moves by IDC. On the product side, IDC integrated Claude as part of Quanta, which is IDC's platform. On the internal side, IDC rolled Claude out across its own business.